Partners still sending legacy CSV files can keep doing so after a move from FTP to a REST API if the API offers a batch upload route. One design authenticates the request, parses the uploaded file as CSV when `req.body.format === 'csv'` and as JSON otherwise, creates every shipment through `Promise.allSettled`, and summarizes the outcome with HTTP 207:

```typescript
res.status(207).json({
  total: results.length,
  successful: results.filter(r => r.status === 'fulfilled').length,
  failed: results.filter(r => r.status === 'rejected').length
});
```

That design is the `/api/v2/shipments/batch` endpoint in the sample TypeScript API of Anthropic's Code Modernization Playbook.